**User, group and permission tools in the Files.com MCP connector**

The Files.com MCP connector brings a Files.com site into Claude, and its tools extend beyond files to users, groups and permissions. Its user tools include `Create_User`, `Find_User` and `Delete_User`. The group tools follow the same pattern with `Create_Group`, `Find_Group` and `Delete_Group`. For permissions, the Claude marketplace listing shows `Create_Permission` and `Delete_Permission`.